During exam week, a homework-help service hits its per-minute ceiling on the backup model sooner than its own counter predicts. The counter adds one each time the backup answers a declined question.

The service sends `speed: "fast"` (fast mode) requests to the Claude API with server-side fallback, which retries a refused request on another model. One case costs double there: an attempt that is refused at fast speed and runs at standard speed counts as two requests against that model's requests-per-minute limit. Thirty such attempts in a minute use 60 requests of the limit.

The developer can count these attempts twice when planning capacity. Another option is to name the fallback model and set `"speed": "standard"` on its entry, so the attempt runs at standard speed regardless of the request's `speed`.